A freelance consultant has installed Anthropic's Marketing plugin from the knowledge-work-plugins repository and wants a write-up of a client's spring promotion, but he is unsure how to start it.

He can run the slash command for the plugin's `performance-report` skill. Its argument hint, the placeholder showing what to type after the command, is `"<time period or campaign>"`, so he can follow the command with either a reporting window or a campaign name:

```
/performance-report last quarter
```

The command is not the only way in. The skill is also triggered when a user asks for a marketing report, a performance analysis, campaign results or a metrics summary. A plain request from the consultant to see the campaign results for the spring promotion therefore fits the skill's trigger as well.